**Q: I was going to flip the production mismatch setting first and then work through the fixes. Is that order OK?**

Reverse it. In a migration to preserved thinking on the Claude API (models such as Claude Opus 5.5, which check that nothing before a thinking block was edited), the production value of `prefix_mismatch_behavior` is the final change, and it ships as a diff of its own with explicit approval. Before applying it, replay your slice of captured conversations and confirm zero new drops of thinking for every cause you fixed. Then set `"error"` or, as a stopgap, `"drop_block"`. If some measured cause is still unfixed at that point, `"error"` is ruled out for production.